Mei administers Claude Code for a robotics company that has only ever used one company-wide set of settings. She wants to start tailoring settings by team but fears that flipping the switch before any team is configured will leave everyone with nothing.

In the Claude Code Managed Settings API (beta, Claude Enterprise only), that case is handled. When she sends `{"mode": {"type": "rbac_groups"}}` to `POST /v1/organizations/claude_code/managed_settings/configuration` with no RBAC Group settings and no default settings in place, the organization settings are copied into a new default in the same write. Members keep the settings they had.

The copy is a snapshot: it does not follow later changes to the organization settings. If the copy cannot be made, the request returns `400` and changes nothing. Mei's call needs the header `anthropic-beta: ce-claude-code-managed-settings-2026-10-06`.